Nicole Hedley, co-founder of the software development company Headstart, consistently chooses Claude's native interface even though she has access to AI-integrated code editors. In Anthropic's case study on Headstart she says of the user experience (UX), "I much prefer Anthropic's UX. I think it's great." She values the ability to work with individual files, easy copy-paste, and Claude's responsiveness, and she finds it "so much easier and faster to use through the Claude UX than through a code editor."